Safety Cases in Enterprise Frontier Safeguards (beta) ask your team to investigate a set of messages, and each one goes through three steps:

1. Anthropic writes the case as a JSON file to your Case bucket, the bucket you select under **Safety Case and Transcript storage**. It adds a Transcript file for every message that it has a copy of.
2. Your team investigates, then writes a response file to that bucket.
3. Anthropic closes the case.

Anthropic can also write Safety Notices about your cases.